**How do I find out which MCP servers are installed across our company's machines?**

Collect the client configuration files. A Model Context Protocol (MCP) client, the host application that launches local servers, keeps its configuration in known locations on each platform. Your endpoint management tooling can gather those files from managed machines, and the result is a live answer to "who is running what, at which version, from which source." Run the collection continuously rather than once, since users add local MCP servers without asking administrators first. The protocol itself can't supply this list, because it cannot inventory processes on machines it does not manage. The same inventory is what you'll use to find every instance of a server that turns out to be vulnerable.